Reading is all that a Claude Enterprise integration can do with sessions through the Compliance API, because both session families are read-only. For work on a user's machine, such as Cowork in Claude Desktop, the integration queries `/v1/compliance/apps/sessions/local`. For work in Anthropic-managed cloud environments, such as Cowork started on claude.ai web, it queries `/v1/compliance/apps/sessions/remote`, which also carries self-hosted Claude Tag sessions and new projects experience sessions. The response value that identifies the product in either family is `product_surface`.